**Q: I'm putting together my first retrieval setup with the Claude API. Splitting the documents seems like boring prep work. Does it really matter how I cut them up?**

It matters a great deal. That step is called text chunking, and it is one of the most critical parts of building a RAG (Retrieval Augmented Generation) pipeline. In RAG, pieces of your documents are inserted into the prompt as context for the user's question, so the way you break the documents apart directly affects the quality of the whole system. With a poor chunking strategy, irrelevant text can land in the prompt, and the AI can then give a completely wrong answer.